**Planning memo: cache costs for an issue triage bot on Claude Fable 5.2**

To: platform team
Re: prompt cache setting on the Messages API

Our bot labels issues in long sessions and sometimes waits for a maintainer. Anthropic measured a similar 20-issue triage job, so its numbers are a starting estimate.

**Assumptions.** The model is Claude Fable 5.2 at `high` effort, which is its default on the Messages API and the level Anthropic measured. List prices per million tokens are $8 USD for input, $40 USD for output, $0.20 USD for a cache read, $10 USD for a 5-minute cache write, and $16 USD for a 1-hour cache write.

**Options.** We can use the 5-minute cache, the 1-hour cache, or keep-alive, meaning the 5-minute cache refreshed by periodic `max_tokens: 0` requests on the unchanged prefix.

**Batch backfill, no pauses.** The 5-minute cache was cheapest at $2.18 USD per session. Keep-alive cost $2.23 USD and the 1-hour cache $2.66 USD.

**Occasional short waits.** With 10% of turns paused, keep-alive cost $2.29 USD, the 1-hour cache $2.82 USD, and the 5-minute cache $4.16 USD.

**A 6-minute wait on every turn.** Keep-alive cost $2.50 USD and the 1-hour cache $2.61 USD. The unassisted 5-minute cache cost $20.36 USD.

**Waits of 45 minutes.** The 1-hour cache was cheapest. Per 5-issue session it cost $0.53 USD, against $0.65 USD for keep-alive and $1.43 USD for the 5-minute cache. Claude Fable 5.1 ranked them the same way at $0.59, $0.71, and $1.68 USD. Both keep-alive figures leave out sessions that lost keep-alive requests.

**Proposal.** Run backfills on the 5-minute cache, use keep-alive where waits are around 6 minutes, and use the 1-hour cache for the queue where maintainers take about 45 minutes.